`normal` is the JSON key that counts Important findings in the severity line, the first line of the Details text on the `Claude Code Review` check run. Code Review, Claude's managed GitHub review service, marks a finding Important when it is a bug that should be fixed before merging. A value above zero therefore means Claude found at least one such bug, and a CI job meant to gate the merge should fail. The other two keys are `nit` for nits and `pre_existing` for pre-existing findings. This example has two Important findings:

```text
<!-- code-review-severity: {"nit":1,"normal":2,"pre_existing":0} -->
```